An alternate-source search can go ahead on a weak finding in the claude-for-manufacturing plugin, provided that it is labeled exploratory and is not presented as answering an established supplier failure. `supplier-quote-request` takes this degraded path instead of blocking when the supplier-caused flag from `root-cause-capa` shows either of two conditions. One is that the supplier cause was not the top-ranked causal chain, recorded as `is_leading_candidate` being false. The other is a `confidence` of `low`.